A freelance web developer keeps a list of every outside service that his tools talk to. Before adding a pattern-making plugin to Claude for a client's background tiles, he wants to write down which site it reaches.

For the Image Generator plugin by MegaScenes, the site is megascenes.com. The plugin's listing in the Claude plugin marketplace has a "What's included" part, and one entry there is a connector, meaning a component that links to an outside service. It is named Image Generator Megascenes, and its description reads "Connects to megascenes.com." The developer can note that connector name and that domain on his list. The plugin assembles modular pattern tiles with MegaScenes from explicit shapes, repetitions, layout and palette, and it saves them in the user's MegaScenes library. Alongside the connector, the listing shows one other included item, shape-composition-megascenes.